**Why a Managed Agents tool ran with no confirmation request**

An operator who enabled server evaluation in Claude Managed Agents may notice tool calls completing with no approval step. That is expected when the server has determined a call to be safe: it executes the way an `always_allow` call does, without reaching the client. A custom tool, which your own application runs, still arrives at the client carrying the mark `allow`. This is the "runs" outcome of the `auto` permission policy; a tool whose calls a person must review first needs `always_ask`.